A regional bank's head of security has watched staff use an AI chat tool for a few months, and now the developers want to let it work on code and carry out multi-step tasks. She wants to hear from people at the vendor how a rollout like that should go before she signs off.

Anthropic's on-demand webinar "Enterprise Readiness: A CISO's Guide to Deploying Claude" is aimed at her situation. In it, Dor Fledel (Product at Anthropic) and Belinda Neal (Managing Director for Financial Services at Anthropic) walk through what a successful enterprise rollout of Claude looks like. The intended audience includes organizations standing up Claude Enterprise for the first time and organizations expanding from chat into Claude Code and agentic workflows. Isaac Payne (Enterprise & Solutions Marketing at Anthropic) is also listed as a featured speaker. Because the session is on demand, she does not need to attend a live event.